# Troubleshooting `ant apply`: versions, vaults, and a misplaced lockfile

`ant apply` is the `ant` CLI command that creates and updates Claude API resources from files in a repository. Its features have different minimum CLI versions, so check your version first.

| What you use | Minimum CLI version |
|---|---|
| `ant apply` itself | 1.30.0 |
| Vault files | 1.34.0 |
| A path under `multiagent.subagents.predefined_agents` or `multiagent.workflows.predefined_agents` | 1.40.0 |

## Agents apply, but a vault file does not

A CLI that is new enough for `ant apply` can still be too old for vaults, which need 1.34.0 or later. If the version is fine, check the contents. A vault is a YAML file in `vaults/` with `display_name` and, optionally, `metadata`, and it has no other fields. A vault written as Markdown is refused if it contains prose, because a vault has no text field to receive it. Delete the prose or switch to YAML.

## A lead agent's subagent path does not work

A lead agent can name a subagent by the relative path to its file:

```yaml
multiagent:
  type: multiagent_20261001
  subagents:
    type: enabled
    predefined_agents:
      - ./reviewer.md
```

This form needs 1.40.0 or later. Upgrade the CLI if yours is older, and confirm that the path is relative to the lead agent's file.

## `claude-lock.json` appeared in a subdirectory

The first run writes this lockfile in the directory where the command ran, which is why you should run it from the repository root. The file holds an `origin` (`base_url`, `organization_id`, `workspace_id`) and a `resources` map keyed by file path, with fields such as `kind`, `id`, `version`, `hash`, and `stamp`. Reading it tells you which resources that run created and in which workspace.